Losing eligibility for the Enterprise Frontier Safeguards (EFS) beta can take a single change that nobody can reverse. The risk matters for a platform company's internal organization, where employees use Claude apart from customer traffic. Enabling the option makes the organization unable to get EFS, and there is no way to switch it off later. The option to keep off is HIPAA readiness.